Assistant directors using a film-shoot scheduler reload the page too early. The line describing Claude's current step updates a few times, then stays unchanged for a long stretch, and they conclude that the request died. The developer is about to add a "connection lost" banner for that moment.

The banner would be misleading. Those lines are thinking titles, the Messages API beta that streams short status text while Claude thinks (`thinking.display` set to `"titles"`, with the `thinking-display-titles-2026-12-01` header on a streamed request). Titles can stop before the reasoning ends, so a gap after the last title isn't a stall, and Claude may still be working through the schedule.

To give users something that keeps moving, add an estimated token count to the same stream. Progress then stays visible after the titles have stopped arriving.